Engineers keep messaging Sofia, an IT administrator, to ask how much of their spending cap they have used. Her company runs Claude Code behind a Claude apps gateway with spend limits, and she wants people to see the figure themselves.

She can give them a Claude Code status line script, which reads JSON session data on stdin and prints to the bar at the bottom of Claude Code. Behind a gateway, the script reads `rate_limits.spend_limit`, whose fields include `used_percentage`, `used_usd` and `limit_usd`. The `rate_limits` object appears only after the first API response, and the dollar fields can be absent. This Python version produces `spend: $314.12 / $500` when `used_usd` is present and `spend: 63%` otherwise:

```python
import json, sys

data = json.load(sys.stdin)
rate = data.get('rate_limits', {})
parts = []
spend = rate.get('spend_limit', {})
if spend.get('used_percentage') is not None:
    if spend.get('used_usd') is not None:
        parts.append(f"spend: ${spend['used_usd']} / ${spend['limit_usd']}")
    else:
        parts.append(f"spend: {spend['used_percentage']:.0f}%")
print(' '.join(parts))
```